The heartbeat in the Model Context Protocol (MCP) Events extension (SEP-3415, created 2026-10-05) is a periodic message used in push delivery, and it does two jobs. One is liveness, which lets a client notice a disconnect. The other is cursor advancement, which keeps the client's resume position current during quiet periods. Only cursor advancement is specific to the Events extension, and SEP-3415 notes that liveness may move to the core MCP protocol.